**Programmatic tool calling as a filter before the context window**

Programmatic tool calling, a server-side Claude API feature in which Claude composes tool calls into a script, can reduce large intermediate results before Claude sees them. The script runs in the code execution container and receives each tool result directly. It can discard what is irrelevant using normal control flow, and only its final output reaches the context window. Large results that should be filtered first are one of the two cases the feature is meant for; chaining many calls is the other.